**Tailoring the scan and the filter with text files**

Adding a project's own scan instructions to the audit prompt of the claude-code-security-review GitHub Action means writing them in a text file and passing its path as `custom-security-scan-instructions`; the instructions get appended to the prompt. Supplying custom rules for filtering false positives works similarly, with a text file path passed as `false-positive-filtering-instructions`. Both inputs can be omitted, and the README lists their default as None.